# Feature cards: watching and steering Claude Code while it works

Each card gives a need, the Claude Code feature that meets it, and what the feature requires.

**Card 1: write to a subagent that is still running.**
The 2.1.345 release (December 10, 2026) added a message box to a running subagent's panel in Claude Code on the web. It appears in most new cloud and Remote Control sessions. For Remote Control, Claude Code must be v2.1.339 or later.

**Card 2: toggle fast mode from the browser.**
For Remote Control, the same release placed the Fast mode switch in the model menu at claude.ai/code. It shows in sessions where fast mode is available and requires Claude Code v2.1.340 or later.

**Card 3: see a long file being written on AWS GovCloud.**
Version 2.1.346 (December 11, 2026) changed Bedrock on AWS GovCloud to show long file writes as they happen. The condition is that `ANTHROPIC_BEDROCK_BASE_URL` names the GovCloud host. To switch the behavior off:

```bash
export CLAUDE_CODE_ENABLE_FINE_GRAINED_TOOL_STREAMING=0
```

**Card 4: select output without dragging.**
In fullscreen mode, click at the beginning of the text and Shift-click at its end. Version 2.1.345 added this. It depends on the terminal, which must pass Shift-clicks through to Claude Code.

If a feature is missing, compare its condition with your setup: the Claude Code version for cards 1 and 2, the base URL for card 3, and the terminal for card 4.